**Q:** Our team is moving a support bot from an older Claude model to a current one to lower Claude API spend. The model choice is still open, but our prompt person is free this week. Can she start iterating now?

**A:** Hold the iterative tuning until the model is locked. In an eval-driven cost-reduction search, prompt hillclimbing (the loop of editing the prompt, rerunning the eval and keeping what improves) happens only on a frozen model. Prompt wins do not transfer across models, so improvements she finds against one candidate can't be counted on if you pick another, and that climb is wasted. Settle the model first, then give her that fixed target.